**Archiving comes third: stop, copy, archive**

Archiving a session of a paused agent on a self-hosted Claude Managed Agents server is the last of three steps:

1. Complete all the steps for stopping the session's sandbox.
2. Copy the session's files.
3. Archive the session.

The order matters because archiving can't be reversed and the session can lose `/workspace`. Permissions matter as well. Under the built-in roles, a pause set by an administrator limits archiving to administrators for as long as it lasts.